**The morning cron job starts failing with 400**

Each day at dawn, a farm-management app posts a new task into a long-running agent session: review the soil sensors and propose a watering plan. One morning this Python call to Claude Managed Agents returns a 400 error:

```python
client.beta.sessions.events.send(session.id, events=[
    {"type": "user.message",
     "content": [{"type": "text", "text": "Plan today's watering."}]},
])
```

The session has reached its budget cap and is idle with `stop_reason: budget_reached`. In that state it accepts only settle events, and the error names them: `user.tool_confirmation`, `user.tool_result`, `user.custom_tool_result` and `user.interrupt`. Anything that starts new work, `user.message` included, is rejected. The settle events do not resume the session either. The job should first update the budget to a value above the consumed list cost, or remove it with `"budget": null`, and then send the day's task.